`cloud_recording:write:recording_registrant` is the granular OAuth scope for creating a Zoom recording registrant, according to the granular scopes reference in the partner-built Zoom plugin of Anthropic's knowledge-work-plugins repository. `cloud_recording:read:list_recording_registrants` lists registrants, and `cloud_recording:update:registrant_status` updates a registrant's status. Registration questions have a pair of scopes: `cloud_recording:read:registration_questions` to get them and `cloud_recording:update:registration_questions` to update them. All five are also listed with `:admin` and `:master` variants.